# Review comments on a team's Claude Code workflow plan

The plan under review sends nearly every task to a subagent, a Claude Code worker that runs in an isolated context and returns results to the main conversation. Some items fit, and others should move.

**Item 1: "Subagent runs the test suite." Approved.** Keeping high-volume output out of the main conversation is one of the strongest cases for a subagent, and the same reasoning covers log files and documentation fetching. Ask for a narrow summary:

```text
Use a subagent to run the test suite and report only the failing tests with their error messages
```

**Item 2: "One subagent finds performance problems, another fixes them." Approved as a chain.** The first subagent returns its results to Claude, which forwards the relevant context to the second:

```text
Use the code-reviewer subagent to find performance issues, then use the optimizer subagent to fix them
```

**Item 3: "Separate subagents plan, implement, and test one feature." Change requested.** These phases share significant context, and the team expects frequent back-and-forth. Both points argue for the main conversation.

**Item 4: "Subagent renames one variable." Change requested.** A quick, targeted edit belongs in the main conversation, especially when latency matters. Unless it is a fork, a subagent starts fresh and may need time to collect context.

**Item 5: "Subagent holds our reusable release checklist." Change requested.** The checklist is meant to run in the main conversation's context, so consider a Skill.

**Item 6: "Subagent answers side questions about what we just discussed." Change requested.** Use `/btw`, which fits questions about content already in the conversation. It can't use tools, and its answer stays out of the history.